**`server.registerResource` and `@mcp.resource` for static resources**

`server.registerResource` is the Model Context Protocol (MCP) TypeScript SDK method that registers a static resource, data at a fixed URI. It takes a name, the URI, metadata with `name`, `description` and `mimeType`, and an async handler that receives `uri` and returns a `contents` array. The `build-mcp-server` skill's reference shows:

```typescript
server.registerResource(
  "config",
  "config://app/settings",
  { name: "App Settings", description: "Current configuration", mimeType: "application/json" },
  async (uri) => ({
    contents: [{ uri: uri.href, mimeType: "application/json", text: JSON.stringify(config) }],
  }),
);
```

Python's fastmcp does the same with a decorator such as `@mcp.resource("config://app/settings")` on a function that returns a string.